Self-hosted sandboxes is the Claude Managed Agents option in which an agent's tools run on your infrastructure and Anthropic runs the service. It is the right choice when tool location is your only requirement. Self-hosted Managed Agents asks more of you: you run and secure a server, its database and your sandboxes, and installing every release is your job as well.